**Q: I report quarterly on how people use Claude Enterprise and whether they like the answers. What data do I lose when we adopt our own key?**

Customer-managed encryption keys (CMEK) take away several inputs. Response ratings are off, so members can't give a thumbs up or thumbs down. Claude smart reports are off regardless of your organization's settings.

Analytics for skills and connectors remain, with changes. They exclude usage in chat, including chat in the unified Claude experience, which brings chat and Cowork together. They hide the names of custom connectors and show a placeholder for the names of custom skills and custom plugins. Switching tools doesn't help, since the changes apply in both the claude.ai analytics dashboard and the Claude Enterprise Analytics API.